# Annotated Python: routing a file 404 to the right follow-up

A file request to Anthropic's Compliance API returns 404 `not_found_error` when the ID exists in no organization the key can read or when the file has been deleted. Deleting a chat in claude.ai is a common route to this, because the attached files usually go too (with exceptions) while the chat stays listed. The follow-up depends on where the ID came from, and this plain Python helper picks it.

```python
def next_step(file_id: str, from_generated_files: bool) -> str:
    if from_generated_files:
        return "look up the chat"
    if file_id.startswith("claude_proj_file_"):
        return "list project attachments"
    if file_id.startswith("claude_file_"):
        return "reconcile activities"
    return "review manually"
```

**Order matters.** The first matching step applies, so an ID taken from a message's `generated_files` array goes to the chat lookup whatever its prefix. Use Get chat messages. A populated `deleted_at`, or a `claude_chat_deleted` activity naming the chat, means that the content is gone and the ID leaves your queue. A 404 on the lookup is a chat-not-found error. For a live chat, confirm the ID against the `generated_files` and `artifacts` arrays; an unlisted file might have been deleted on its own.

**Project files.** The body reads `No file is found with the provided id.` Saving issues a new ID, so an older one usually fails while the file remains. `GET /v1/compliance/apps/projects/{project_id}/attachments` shows the current ID.

**Files with a `claude_file_...` ID.** Reconcile against recent `claude_file_uploaded` or `claude_file_deleted` activities.

The helper takes the ID you sent. For `claude_file_...` IDs, the file and generated-file endpoints answer `File not found: <UUID>`, which gives the underlying UUID instead.